**A conversation about replacing the compaction prompt**

Two engineers were tuning a debugging agent on Claude Sonnet 5.6. It used threshold compaction, the beta Messages API feature (header `compact-2026-01-12`, edit type `compact_20260112`) that summarizes older context at a token threshold.

"I'd like shorter, more code-heavy summaries," Ines said. "What is Claude being told right now?"

"You haven't set `instructions`, so it gets the default prompt for the model," Tomas said. "The defaults vary by model. What they share is a request for a summary in `<summary></summary>` tags containing whatever is needed to resume the task in a future context window. One of them mentions state, next steps and learnings."

"So I add a sentence about code to that."

"You can't add to it. Your text becomes the entire prompt, and on Sonnet 5.6 that has two consequences. The default there, as on Claude Opus 5.6, tells Claude to leave out any value that the system prompt or system messages say not to reveal, to keep the rule that protects it, and that content the user shared may be included. You would need to say the same yourself."

"And then the summary is safe to display?"

"No. It can still contain confidential values, so end users shouldn't see it."

"What's the second consequence?"

"With a custom prompt, Sonnet 5.6 summarizes from the visible conversation alone. If Claude ruled out a cause of the bug only inside an earlier thinking block, that won't reach the summary. The same holds for Claude Sonnet 5.5, Claude Opus 5.6 and 5.5, Claude Fable 5.2 and 5.1, Claude Mythos 5.2 and 5.1, and Claude Haiku 5.5."

Ines needed those ruled-out causes in the summary, so she kept the default prompt.